A per-person breakdown of a past Zoom meeting, in the Zoom plugin's minutes-calculation guide, lists each participant's name, email (read from the Reports API field `user_email`) and time in minutes. Alongside that list come meeting-level values: topic, start time, end time, `hostMinutes`, `participantCount`, and `totalParticipantMinutes` rounded with `Math.round`. All of it is the return value of `getMeetingUsage`, which builds the entries like this:

```javascript
const participantMinutes = participants.data.participants.map(p => {
  const duration = p.duration; // Already in seconds
  return {
    name: p.name,
    email: p.user_email,
    durationMinutes: Math.round(duration / 60 * 100) / 100
  };
});
```